The run's limit of 1,000 matters most for Claude Managed Agents (beta) dynamic workflow jobs that include reviews. Having a second agent review every item adds about one more agent per item, on top of the agent that first handled it. When such a job could go over the limit, the agent's `system` prompt should have each agent take several items instead of one, which lowers the number of agents the run needs.